Whatever you write beneath the frontmatter of a deployment file for `ant apply` becomes the opening instruction for each scheduled session, delivered as a `user.message`. That text fulfills a rule of scheduled deployments in Claude Managed Agents (beta): there must be one or more events that get each session's work under way. A `user.define_outcome` event satisfies the rule as well. In the Python SDK these events go in the `initial_events` argument of `client.beta.deployments.create`.